**Were `insert` and `create` added later?**

*My recollection is that Claude's text editor tool started out with just viewing and string replacement, and the other commands came in updates. Right?*

All of them were there from the start. The text editor tool launched on October 22, 2024 as `text_editor_20241022`, together with Claude Sonnet 3.5, a model that has since been retired. That initial release covered viewing, creating and editing files through five commands: `view`, `create`, `str_replace`, `insert` and `undo_edit`.

The command set later shrank. On April 29, 2025, `text_editor_20250429` for Claude 4 removed `undo_edit` and kept the other four. The addition on July 28, 2025, in `text_editor_20250728`, was an optional parameter named `max_characters`.